The `wrkspc_` prefix marks workspace identifiers on Claude Platform, where a workspace is a unit for organizing API usage inside an organization. A full identifier looks like this:

```
wrkspc_01JwQvzr7rXLA5AGx3HKfFUJ
```

The format covers the default workspace too. Although every organization has that workspace and it cannot be renamed, archived, or deleted, its ID takes the same `wrkspc_` form as the ID of any additional workspace.